A freelance developer, Kenji, counts the bugs he closes with a button in his Claude Code mod, a plugin whose code draws a pane. His `session.start` hook loads the saved number once, and each press adds one to that copy and saves it. After an afternoon with a second local session open, a press in the first window wipes out everything the second one counted.

His copy had gone stale. Local sessions running the mod share one `$.store`, so for a value that several of them change, the mod should call `$.store.get` inside the callback, right before writing, and build the new value from that result:

```javascript
onPress: async () => {
  const saved = Number((await $.store.get('count')) ?? 0)
  await $.store.set('count', saved + 1)
}
```

A gap remains: if another session writes between this `get` and this `set`, that write is still lost.